Amara runs a concentrated portfolio of a dozen stocks. While updating her case for one of them with Claude, she mentions the others, and she also wonders whether today's work will be usable when she returns next month.

Two notes in the thesis-tracker skill, from the equity-research plugin in Anthropic's anthropics/financial-services repository, apply to her. If the user manages multiple positions, the skill tells Claude to offer a full portfolio thesis review, which covers the investment thesis (the core argument) behind each position. It is an offer, so Amara can accept it or stay with the single stock.

The skill also tells Claude to store thesis data in a structured format so that it can be referenced across sessions. That matters for a tool whose purpose is to track key data points, catalysts and thesis milestones over time.